A bioinformatician had several terabytes of sequencing reads on her lab's own machines and was copying slices onto a laptop whenever she wanted help from the Claude Science desktop app. The copying was slow and left duplicates everywhere.

The better fit is running Claude Science next to the data, on a Linux server or virtual machine that she controls. The datasets then stay on the lab's infrastructure.

Two limits apply. Whatever Claude reads into the conversation, such as file contents or command output, is still sent to Anthropic as part of the request. And Claude's inference, the model's work of producing a response, still runs on Anthropic's service, so the setup moves the app but not the model.

Access to the standalone Claude Science app ended on December 16, 2026, or January 8, 2027 for Enterprise, and Claude Science is now in Claude.